**Q: Our job runner logs only error bodies. Can those still tell me which message broke preserved thinking on Claude Fable 5.2?**

Usually. Send the beta header `thinking-binding-controls-2026-08-01` and set `thinking.block_binding.prefix_mismatch_behavior` to `"error"`. A replayed thinking block whose earlier conversation changed then produces a 400 from the Messages API, and its text carries the diagnosis for code that never sees headers. It usually closes by naming the first changed path:

```text
Content that preceded this block when it was created is missing from this request, starting at `messages.2`.
```

In that example, start your search at `messages.2` in the request you sent. The closing sentence varies with the kind of edit and is sometimes absent, so log the whole message and have your tooling tolerate a missing path.